**Q: Claude's NDA review quotes every clause and looks thorough. Can I forward it as is?**

Read and evaluate it first. Check Claude's review in this order:

1. Find each quoted clause in the draft, and confirm both the wording and the section number.
2. Wherever the review says "no clause found," search the draft yourself.
3. Compare the findings with your own redline from that negotiation, which is why a recently negotiated NDA makes a good first test.

When something is wrong, tell Claude in the same chat and ask it to correct the review. Asking up front for cited sources and stated assumptions makes the checking easier. Anthropic's AI Fluency course calls this kind of evaluation discernment.